A plumber named Henrik wants to start advertising in his town, but he has no idea which search phrases people type or what a click on each one would cost him. The Adspirer Advertising Agent, a Claude marketplace plugin that connects Claude to ad platforms through Adspirer's hosted MCP server, addresses both questions. According to its listing, the plugin researches keywords with live CPC (cost per click) and search volume, so Henrik could compare phrases by price and by how often they are searched. The listing also says it can launch and optimize three kinds of campaign: PPC (pay-per-click), paid social and retail media. Henrik could therefore move from choosing keywords to starting a pay-per-click campaign and then refining it, all from Claude.